An error-free search is no proof that nothing was filtered in Claude Managed Agents. Results from hosts that the tool's allow-list or block-list excludes disappear without any error for the agent. Fetching is the noisy case: a call outside its list comes back as an error result, with `is_error: true` on the `agent.tool_result` event. The tool that reports the block is `web_fetch`, and the one that omits results silently is `web_search`.